While troubleshooting a teammate's laptop, an IT support technician asks Claude Code to work out why a tool is being blocked. Claude finds the file on disk that holds the organization's centrally issued configuration and proposes changing it. A prompt appears asking for approval, and the technician wonders whether something is misconfigured.

The prompt is intended. That file is the local copy of the organization's server-managed settings, and Claude Code 2.1.314, released October 30, 2026, changed Claude's file tools to ask before editing it. They already asked before editing a user's own settings files, and the release gave the organization's local copy the same treatment.

The technician should read the proposed edit in the prompt and approve or decline it there. On a machine where no such question appears, running `claude --version` shows whether the install predates 2.1.314.